**Research in Claude does the assembling**

Research is a Claude feature that spares the user from piecing together information themselves. When someone studies target roles and companies in depth for a career plan, Research does the searching across their tools and the web and brings the results together in a thorough report with source citations. The user enables it from the (+) menu in the chat bar.